**Q: Our organization already set a custom data retention period for Claude. I assume the Outlook add-in follows it?**

It doesn't. Claude for Outlook does not inherit custom data retention settings that your organization may have configured, so the period you set elsewhere does not determine how long the add-in's data is kept.

For Claude for Outlook use, inputs and outputs are deleted on Anthropic's backend within 30 days of receipt or generation. Exceptions to that 30-day window are described in Anthropic's privacy article [How long do you store my organization's data?](https://privacy.claude.com/en/articles/7996866-how-long-do-you-store-my-organization-s-data), so read it alongside the 30-day figure when you record how the add-in's data is retained.